# The life of a chat sync source in the Claude Compliance API

A sync source is a connection that syncs external content into Claude chats. The activity feed of the Claude Compliance API, returned by GET `/v1/compliance/activities`, has three activity types for chat-scoped sync sources. Each one identifies its source by a tagged ID in `claude_chat_sync_source_id`.

**Connection.** When a source is connected, the feed records `claude_chat_sync_source_created`. Its `provider` string names the external provider behind the source. Example values are `github`, `google_drive`, `outline`, `slack`, `salesforce`, `google_calendar`, `gmail`, `asana` and `mcp_resources`. The activity can also carry `resource_descriptor`, a short identifier for the connected resource in a form that depends on the provider: `owner/repo` for GitHub, or a file ID for Google Drive. That field is optional and can be null.

**Update.** A `claude_chat_sync_source_updated` activity records an update to the source's configuration. Here `resource_descriptor` describes the resource as it stands after the update. The optional, nullable boolean `config_changed` reports whether the stored configuration changed, and sync settings such as path filters count as configuration. A re-sync or a metadata-only refresh of the same resource yields `false`, so an update activity does not always mean that a setting was edited.

**Disconnection.** When a source is disconnected from Claude chats, the feed records `claude_chat_sync_source_deleted`. The `provider` field exists on this activity too, but for deletion events its value is always `unspecified`. A reader who sees only the deletion learns which source ID went away and cannot tell whether it was backed by Slack, Gmail or another provider. To recover the provider, match `claude_chat_sync_source_id` against the creation activity for the same source.